**I ran the thinking probe on my captures and it just printed a plan. Is it broken?**

It is working as designed. `drop_block_probe.py` replays captured Claude API requests to find thinking blocks invalidated by history edits on preserved-thinking models such as Claude Fable 5.1. It sends nothing unless you pass `--yes`, so a bare invocation prints the plan and stops.

To send the requests, add the flag:

```text
python3 drop_block_probe.py captures/ --yes --json probe.json
```

Each `/v1/messages` request in that replay is billed, so estimate the cost beforehand. If the capture folder is large, the `--max-requests` and `--max-conversations` flags cap the size of a first run.